A team that wants changes to its agents reviewed the same way as its code can get that by keeping agent descriptions in repository files. Because agents and related resources such as environments, skills, memory stores, and deployments live in those files, edits to them can pass through the team's code review. Anthropic made this claim on September 3, 2026, in the changelog entry announcing the ant CLI's `ant apply` command.